Twelve customer interviews, a stack of industry articles, and two academic papers sit waiting for Priya, a product researcher who must brief her team on Friday. Her usual method is highlighting everything and copying quotes into a long document.

Claude Cowork is suited to this work. Cowork, available on paid Claude plans, lets Claude carry out multi-step tasks rather than answering one prompt at a time. For research synthesis, it combines information from web searches, articles, papers, and notes into coherent reports or summaries. For transcript analysis, it extracts themes, key points, and action items from meeting notes, interviews, or lecture recordings.

Priya starts a Cowork task from the message box, provides her materials, and asks for the themes and action items from the interviews plus one report that merges them with the articles and papers. She can step away and return to finished work.